A technician has a board that will not power on and does not know where to put her probe first. Wrench Board, Alexis Chapellier's second-place project in Anthropic's Built with Opus 4.7 Claude Code hackathon, guides that search.

She supplies three things: a schematic, a boardview (the view of the board on which components can be pointed out), and a description of the symptoms. The agent creates a unified electrical graph and reasons over it. It then points to the exact pad to probe, reads the measurements, and updates its hypotheses. That cycle continues until it diagnoses the issue. The tool therefore does not settle on an answer from the symptoms alone, because the measurements feed back into its hypotheses about the fault. It is meant to help independent technicians with complex repairs.